After a hackathon, a telecom's developer-relations engineer wants to clear out throwaway chats and code artifacts. Her script lists everything through Claude's Compliance API without trouble, then fails on the first removal with a 403 `permission_error`:

```text
Missing required scopes. Got: ['read:compliance_user_data'] Needed: ['delete:compliance_user_data']
```

Permission to read content does not include permission to remove it. `DELETE` endpoints on chats, files, projects and code artifacts require `delete:compliance_user_data`. That scope is kept separate from `read:compliance_user_data` so that read-only audit keys cannot delete content. On a delete endpoint the message says `Needed:` and names the one required scope.

A Compliance Access Key's scopes are fixed at creation, so she creates a new key with `delete:compliance_user_data` selected and resends the requests. She checks the ID list first, because Compliance API deletes are permanent.